Claude Opus 4.7 marks the dividing line between two word-per-token ratios, because the current tokenizer was introduced with it.

| Models | Content of 1M tokens |
| :---- | :---- |
| Before Claude Opus 4.7 | about 750k words |
| Current tokenizer | roughly 555k words, or 2.5M Unicode characters |

A word estimate made for an earlier Claude model overstates what the same number of tokens holds on the current tokenizer.